**I'm writing a health check for our scheduled agents and only want an alert when the platform stopped one, not when a human did. What do I key on?**

Read `paused_reason` on the deployment. In Claude Managed Agents scheduled deployments (beta), a pause call sets that field to `{"type": "manual"}`, which your check can ignore. When a failed run causes an automatic pause, `paused_reason.error.type` carries the same value as that run's `error.type`. An archived subagent, for instance, shows up as `agent_archived_error` in both places, so the alert can name the cause directly. The field is cleared when the deployment is unpaused, so capture the value before anyone resumes the schedule if you want it for an incident note.